Henrik's old shell profile for Claude Code contains a line meant to give Claude a fixed allowance for thinking. It worked on Opus 4.6, but since he moved to Sonnet 5 it seems to have no effect.

```bash
export CLAUDE_CODE_DISABLE_ADAPTIVE_THINKING=1
```

This variable concerns adaptive reasoning, which makes thinking optional on each step. On Opus 4.6 and Sonnet 4.6, setting it to `1` reverts to the previous fixed thinking budget, which `MAX_THINKING_TOKENS` controls.

Other models don't offer that choice. Fable models, Sonnet 5 and later, Haiku 5.5, and Opus 4.7 and later always use adaptive reasoning, so neither the fixed budget mode nor `CLAUDE_CODE_DISABLE_ADAPTIVE_THINKING` applies to them.

On Sonnet 5, Henrik adjusts the effort level with `/effort`, the primary control for the amount of thinking. A fixed budget would require running Opus 4.6 or Sonnet 4.6.